Marisol directs engineering at a logistics firm, and her finance chief has asked whether an AI coding tool does anything besides write functions faster. She wants to point to real companies that have found other uses.

Chapter 7 of Anthropic's guide "Scaling agentic coding across your organization" gives her two names. The chapter, titled "Beyond the obvious: innovative agentic coding applications," said that organizations like Brex and Rakuten were discovering that Claude Code's capabilities extend far beyond basic code generation into transformative business processes. It opens by observing that the most exciting use cases often come from unexpected places.

When she cites this, Marisol should present it as Anthropic's claim and give its date. The guide states that it reflects insights as of August 2025, and it cautions that best practices continue to emerge because agentic coding evolves rapidly.